What should come after the Helm step in a deploy job? The developer automating settings changes for a newspaper's crossword-hint agent has a job that ends once the chart is applied, with nothing to restart or verify the servers.

Self-hosted Claude Managed Agents on Kubernetes needs two more commands after the `helm upgrade` that carries a settings edit. The first restarts the servers, and the second checks the result, with a five-minute timeout:

```bash
kubectl -n cma-server rollout restart deployment -l anthropic.com/role=server
kubectl -n cma-server rollout status deployment -l anthropic.com/role=server --timeout=5m
```

If the status check fails, someone should fix it right away. When the new servers can't start, the old ones carry on with the old settings, but only until they restart. The crossword job should therefore alert a person on failure instead of treating continued service as a good sign.